**LOIS in the Claude marketplace: an overview**

LOIS is the legal AI assistant made by Filevine. A connector for it appears in the Claude marketplace at claude.com/marketplace/plugins/lois, and the listing page offers an "Add to Claude" button for adding it. The listing summarizes the connector in one line: "Ask questions about your Filevine matter documents and get answers grounded in them."

The connector's purpose is narrow and specific. A user working in Claude can pose a question about the documents belonging to one Filevine matter and receive an answer drawn from those documents. The exchange happens inside Claude, so the user does not need to open the LOIS console to get the answer. The scope described is a single matter.

There is one stated prerequisite: the user needs a Filevine account that includes the LOIS product. An account without LOIS does not meet that requirement.

Two tools make up the connector's interface to Claude:

- `ask_lois`
- `handshake`

Taken together, these points describe a question-and-answer link between Claude and Filevine's legal AI assistant. It is found through the Claude marketplace, it depends on an existing LOIS entitlement in Filevine, it answers from the documents of one matter, and it exposes exactly two named tools.